**Our admin controls plugins and Product Management hasn't shown up for me. I assume that blocks me from doing a competitive teardown in Claude Cowork?**

It doesn't block you. The Product Management plugin is optional for this job. It supplies `/competitive-brief` and other market-analysis skills as a starting point, with a structure for building a matrix and scoring gaps, but an ordinary prompt works without it.

Skip the plugin step, point Claude at a folder with your product files, and describe the job yourself. Name the competitors, tell Claude to browse their product, docs, changelog, pricing page and recent reviews, and ask for a feature and positioning matrix that calls out wins, exposures and anything they shipped last quarter that you haven't answered.